**Mock tools in the Claude Agent SDK workshop**

The Claude Agent SDK workshop (the `anthropics/agent-sdk-workshop` repository) ships with tools that are all mocks. A tool here is a Python function that the agent calls to fetch data, and each mock answers from a static JSON file instead of a live service. The mock `search_knowledge_base` tool, for example, loads `knowledge_base.json` and matches article titles against the query. Any one of these tools can be swapped for a real API integration when the agent needs live data.